**Matching the token audience to the bootstrap server**

A bootstrap server, the HTTPS endpoint that hands each Claude Desktop user their configuration, receives the user's OpenID Connect token as Bearer. That token's audience has to be the one the server validates, so choose the requested scopes with the server's check in mind. List them in one string with a space between each, and don't leave the string empty. Claude Desktop reads it from `scopes`, an attribute of the `bootstrapOidc` key that has existed since version 1.10628.0.